**Per-request limit versus whole-loop allowance in the Claude API**

An agentic loop can run over many Messages API requests, so token limits come in two scopes. A strict bound on what one request generates comes from `max_tokens`. A soft allowance for the entire loop comes from `task_budget`, set in `output_config` with the `task-budgets-2026-03-13` beta header on a supported model such as Claude Sonnet 5.6. Since the scopes differ, no ordering is required between the numbers: the loop allowance may be larger than the per-request bound, or smaller.